Prompt evaluation is automated testing of a prompt written for Claude. It produces objective metrics that show whether the prompt is actually effective, so the developer does not have to guess. Its subject is measurement, which separates it from prompt engineering, the collection of best practices used to write and improve prompts in the first place.